**The `error` field of Claude Code's `system/api_retry` event**

`error` is a string on the `system/api_retry` event, which Claude Code writes to `stream-json` output before retrying a failed API request. It gives the category of the error and takes one of twelve values: `authentication_failed`, `oauth_org_not_allowed`, `account_on_hold`, `billing_error`, `rate_limit`, `overloaded`, `invalid_request`, `model_not_found`, `server_error`, `max_output_tokens`, `cloud_credential_error`, or `unknown`.